**We can't afford a night shift, and every busy season buries us. Do those count as good reasons to put Claude on support chat?**

Both do. Anthropic's customer support guidance for Claude Platform names them as two separate indicators for automating parts of support.

The first is a requirement for 24/7 availability. Keeping human agents on continuous coverage can be expensive and hard to arrange, while Claude can offer support at any hour without getting tired.

The second is rapid scaling in peak periods. When query volume jumps suddenly, Claude can absorb the increase, and you don't have to hire and train extra staff to get through it.